When React, Vue or Angular shows up in a codebase, the claude-automation-recommender skill suggests the official Claude Code plugin for UI development, frontend-design. The skill's reference describes the plugin's key features in these words: "Production-grade UI, avoids generic aesthetics". The recommender skill itself is part of the claude-code-setup plugin in the anthropics/claude-plugins-official repository.